**Marking servers, tools, prompts and resources with images in MCP**

To show which server or client is in use, to picture what a tool does, to place an image next to a prompt template, or to signal a resource's type, the Model Context Protocol (MCP) uses one mechanism. In the 2026-07-28 specification these four purposes correspond, in order, to the objects `Implementation`, `Tool`, `Prompt` and `Resource`, and each of them can carry icons.